Before booking a truck, a freight broker's agent must get a coordinator's go-ahead. The developer books as soon as a "yes" comes back on the event feed and never checks whether the coordinator's screen produced it.

In a Claude Managed Agents session created with async tools (`async_tools={"type": "enabled"}`), an echoed `"allow"` isn't enough: a script the agent wrote can confirm its own call if it has a Developer API key or a Claude API access token, so don't give it one. In Python, also keep an `approved` set that only your approval function fills.

```python
# event loop, on user.tool_confirmation; asked holds the waiting custom calls
call = asked.pop(event.tool_use_id, None)

# in the thread that runs the tool
if call.evaluated_permission == "ask" and call.id not in approved:
    raise PermissionError("this client didn't approve the call")
```

Catch that exception and send it as a `user.custom_tool_result` with `is_error` True. The `pop` removes the call from the waiting list whether the echo says allow or deny.